If a federation rule is already enabled for a workspace and that pairing needs to come under Terraform management, two IDs identify it together. They are joined by a slash in the order `<federation_rule_id>/<workspace_id>` and passed to `terraform import`. The Anthropic Terraform provider, currently in public beta, accepts this composite ID for its `anthropic_federation_rule_workspace` resource, as in the following command.

```shell
terraform import anthropic_federation_rule_workspace.example_federation_rule_workspace '<federation_rule_id>/<workspace_id>'
```